# Glossary: Five Terms for Hill-Climbing a Claude App Against an Eval

**Hill-climbing.** Improving a Claude-powered app in rounds: run a fixed eval, study the failures, make a change, run it again.

**Held-out test split.** The eval cases kept apart from the train cases used for iteration. The analyzer, which reads transcripts and proposes changes, opens train transcripts only. Nothing from a test case may shape a proposal, and the headline number is taken from test. This wall is the only thing that distinguishes a real improvement from an overfit one.

**Failure class.** A label stored for each attempt, with four values: refusal, harness-or-serving error, timeout, genuine failure. The label exists because a zero can mean different things. A safety refusal says nothing about missing capability, and an attempt killed by the harness is neither a refusal nor a capability miss. Reports list refusal-zeros apart from capability-zeros and do not blend them into one average.

**Scrub predicate.** The rule that identifies anomalous zeros for removal. One example is an attempt that completed with score 0 while its wall-clock time and request count were far below the task's normal floor. The predicate is pre-registered, meaning that it is decided before any scores exist, and the report shows both the raw and the scrubbed results.

**De-fluff pass.** A cleanup of the prompt performed in every round. Its target is vague, unfalsifiable advice, which builds up as edits accumulate. Left in place, that sediment costs tokens and dilutes the instructions that matter.